**Q: Am I right that the example abbreviations in the clinical-trial-protocol skill (anthropics/healthcare) include SUSAR and MedDRA, not just AE and SAE?**

Yes. Alongside AE (Adverse Event) and SAE (Serious Adverse Event), the sample list for Section 10.14 in Step 4 of Anthropic's skill has SUSAR, expanded as Suspected Unexpected Serious Adverse Reaction, and MedDRA, the Medical Dictionary for Regulatory Activities. Other safety-related entries are CTCAE (Common Terminology Criteria for Adverse Events), SOC (System Organ Class), DSMB (Data Safety Monitoring Board), ULN (Upper Limit of Normal) and WOCBP (Women of Childbearing Potential). The skill offers these as examples, and it asks Claude to produce a complete alphabetical list tailored to the protocol at hand.